A mod author who needs the text most recently selected in Claude Code's fullscreen mode has had a call for it since version 2.1.288. Mods are plugins able to change deeper behavior in Claude Code. Besides the text, the result includes the transcript row, on the condition that the selection falls inside a single row. The call that provides this is the following:

```
$.ui.selection()
```